**The `mcp-proxy` and `tunnel-client` logs after a Compose change**

The `mcp-proxy` and `tunnel-client` logs confirm a Docker Compose change to a Claude Enterprise MCP tunnel. The first belongs to the proxy and should show `mcp-proxy listening`. The second belongs to the tunnel client and should show `relay authenticated` without any `at capacity` line.

```bash
docker compose logs mcp-proxy
docker compose logs tunnel-client
```

Run these in the install's deployment directory. When the tunnel client's output differs from that pattern, look for the cause under "Tunnel client errors".